An estimate for a brewery's order-forecasting agent lists one task: "Write Terraform, apply, done." The engineer assumes the apply will set up everything on Amazon Bedrock, including the project and the permissions.

The estimate is missing work. For Claude Managed Agents on Amazon Bedrock, the Anthropic Terraform provider does not create Amazon Bedrock projects, and it does not create IAM roles. Both must be arranged by other means.

```hcl
provider "anthropic" {
  platform       = "bedrock"
  aws_region     = "us-east-1"
  aws_account_id = "123456789012"
  workspace_id   = "proj_01AbCdEf23GhIj"
}
```

Here `workspace_id` only points at a project, and the provider never confirms that the project is real. The engineer has to verify the ID himself, or omit the line to use `default`. With a nonexistent project, a run that reads or deletes a resource stops with `Cannot tell whether the resource exists`.